Freeing the chat, video and scheduled callback services of Zoom Contact Center on Android happens in an overridden `onDestroy()` in the Zoom plugin's Kotlin samples (GitHub repository anthropics/knowledge-work-plugins). Each service is released by passing the same value it was initialized with, so chat and video pass their entry IDs (`chatEntryId`, `videoEntryId`) and scheduled callback passes its key. `super.onDestroy()` runs last. The method that does the releasing is `releaseZoomCCService`, shown here for the callback service:

```kotlin
ZoomCCInterface.releaseZoomCCService(callbackApiKey)
```